Dmitri has inherited a coworker's Claude Code plugin and is staring at an unfamiliar folder tree, trying to work out which file does what before changing anything.

A Claude Code plugin is a directory that loads as one unit, and most plugins start with the same six locations under their own directory, the plugin root:

- `.claude-plugin/plugin.json` is the manifest, the file that names the plugin.
- `skills/` holds one `<name>/SKILL.md` directory per skill.
- `commands/` holds flat Markdown files, the older form of skills; new plugins should use `skills/`.
- `agents/` holds one Markdown file per subagent.
- `hooks/hooks.json` holds the hook configuration.
- `.mcp.json` holds MCP server definitions.

These are the common starting points rather than the full layout. A missing folder is no cause for concern, because a plugin includes only the directories it uses.